**Why an allowed command is still blocked or still prompts**

A call to `aws s3 ls` is refused in Claude Code even though `Bash(aws s3 ls)` is among your allow rules. A wider deny rule such as `Bash(aws *)` produces that result, because it stops all calls that match it, however precise the competing allow rule is. A similar surprise is a confirmation prompt for a command you explicitly allowed, which happens when an ask rule also matches the call. Both outcomes follow from rule precedence: deny and ask rules outrank allow rules.